A language-learning app keeps several Google Cloud projects, and the credential given to its conversation-practice agent names none of them. The developer needs to tell the server which project the model calls belong in.

On a self-hosted Claude Managed Agents server using the `vertex` provider, `inference.project_id` (`CMA_INFERENCE__PROJECT_ID`) names the Google Cloud project that the calls are made in. It has no default and is required unless the Google credential names a project, so this deployment must set it:

```yaml
inference:
  provider: vertex
  project_id: <google-cloud-project>
  region: <agent-platform-location>
```

The `inference.region` line is there because `vertex` always requires a location in Google Cloud's Agent Platform. `inference.project_id` applies only to `vertex`. A deployment whose credential already names a project can leave it out.